A Claude API spend total that looks a hundred times too large has probably been read as dollars when the report gives cents. To build a correct spending profile, request `GET /v1/organizations/analytics/cost` from the Usage and Cost Analytics API, group by `model`, `cost_type` and `token_type`, and add up the rows. Grouping by token type shows what the cache split comes to in money. The value being summed, always in cents, is the `amount` field.